**Q: I run marketing ops and I'm not a lawyer. I figured that if I say so during setup, the product-legal plugin locks me out of launch reviews. True?**

It doesn't. The cold-start-interview skill in the product-legal plugin (Anthropic's anthropics/claude-for-legal repository) tells Claude to let non-lawyer users know that every feature stays available: launch review, feature risk assessment, marketing-claims review and triage. The framing is what shifts. Outputs come as research for attorney review rather than verdicts, so in place of "cleared to ship" you get "here's what I found and here are the questions to ask before you ship." The skill calls that more useful than a green light you can't be sure of. It also instructs Claude to give this explanation once, not to repeat it on every output.